**What kind of integration the Claude Tag HubSpot connector is**

The HubSpot connector for Claude Tag works by calling HubSpot's HTTP API, with `api.hubapi.com` preset as its allowed website. Two similar-sounding things are different from it. The connector is not an MCP server, and it is not the personal connector that a member might have on claude.ai. An admin sets it up in Organization settings with a private app token from HubSpot.